**So we've been running Messages API calls on Claude Platform on AWS and are now trying Managed Agents there too. Do the safety refusals work on fewer models for agents? Is that part even generally available?**

The model set doesn't shrink, but the status differs. Classifier refusals, which occur when a safety check on a request or response declines it, are in beta for Managed Agents on Claude Platform on AWS, whereas the Messages API status is Available.

Both APIs cover the same nine models on that platform: Claude Fable 5.2, Claude Fable 5.1, Claude Fable 5, Claude Opus 5.6, Claude Opus 5.5, Claude Opus 5, Claude Sonnet 5.6, Claude Sonnet 5.5 and Claude Haiku 5.5. In Managed Agents, as in the Messages API, classifier refusals are always on.